The plan for the support-desk example in anthropics/single-agent-loop-kit, dated 2026-10-08, suggests that some prompt rules can move into tools. It classes the account rule "never print a full street address" as an output rule and says to consider having the tool return a masked address so that it cannot leak. It classes the diagnostics rule "WARN lines are informational, ERR lines matter" as a filter rule that could live in the log tool. Both are suggestions in the plan, not completed changes.